**`https://api.anthropic.com/v1/messages` with cURL**

The endpoint `https://api.anthropic.com/v1/messages` is the Claude Messages API. This cURL request to it sets three headers: `Authorization` with a bearer token printed by Anthropic's `ant` CLI, `anthropic-version: 2026-10-21`, and `content-type: application/json`. The JSON body gives `model`, `max_tokens` and `messages`, here for Claude Opus 5.6.

```bash
curl https://api.anthropic.com/v1/messages \
  -H "Authorization: Bearer $(ant auth print-credentials --access-token)" \
  -H "anthropic-version: 2026-10-21" \
  -H "content-type: application/json" \
  -d '{
    "model": "claude-opus-5-6",
    "max_tokens": 1024,
    "messages": [{"role": "user", "content": "Hello, Claude"}]
  }'
```